A support team lead inherits responsibility for Claude Tag in her company's Slack and asks what can be configured, and which value wins when the organization and a workspace disagree.

The Anthropic Terraform provider (public beta) shows the list in its `anthropic_beta_claude_tag_slack_workspaces` data source. Each workspace's read-only `settings` has six members: `enabled` (whether Claude is on), `environment_id`, `guest_policy`, `instructions`, `model` and `reply_mode`.

Values come from settings levels, such as the organization's Slack defaults or the workspace itself. For four of the six, `enabled`, `environment_id`, `guest_policy` and `model`, the nearest settings level that sets the value decides. The other two follow their own rules: `instructions` text is joined across levels, broadest first, and `reply_mode` is stored only by a channel, so it is always null on a workspace. Setting `include_inherited = true` shows her what applies once the organization's Slack defaults are counted.